**I see two reader files in the Claude for Healthcare plugin, one ending in `-mcp` and one in `-cli`. Am I right that they do the same job over different transports?**

That's correct. `documents-reader-cli.md` fills the same reader role in the Contract Reasoning skill as `documents-reader-mcp.md`, but for the CLI transport. It reaches the engine, the plugin's local document server, with Bash instead of MCP tools, and it has no ToolSearch, so it can't go find another server.

The skill's README calls the CLI worker the weaker path. Its shell access is scoped to `Bash(node:*)`, but `node -e` can run anything, so the scoping raises the cost of an injection without containing one. The README advises preferring the MCP path when you have it.